`"bash_code_execution_result"` is the `b.Content.Type` value that marks a normal result in a `BashCodeExecutionToolResultBlock`, the Anthropic Go SDK's block for output from the non-beta `CodeExecutionTool20260521Param` tool. With that type, `b.Content.Stdout` has the standard output, `b.Content.ReturnCode` the exit code, and `b.Content.Content` the generated files. Every other type means an error, reported in `b.Content.ErrorCode`. Because `b.Content` is a union, the type is checked before anything else.

```go
case anthropic.BashCodeExecutionToolResultBlock:
    if b.Content.Type == "bash_code_execution_result" {
        fmt.Println("stdout:", b.Content.Stdout, "exit:", b.Content.ReturnCode)
    } else {
        fmt.Println("error:", b.Content.ErrorCode)
    }
```